A deny or ask permission rule in Claude Code's managed settings controls the tool calls of an MCP App, the widget returned by a server that Claude Code connects itself in a Claude Desktop on 3P Code session (tool calls need 20.3155.0 or later). A deny rule blocks the tool, and an ask rule has Claude Code ask before each call. If the device or the WSL distribution has no managed settings yet, first read Anthropic's procedure for adding a key to them. Otherwise the new settings can replace the policy that Claude Desktop supplies to Claude Code, or end WSL sessions.